**New name, new empty folder: when to restart**

Restarting customer-owned storage setup on Google Cloud takes three things in Enterprise Frontier Safeguards (beta): deleting the storage destination, which is Anthropic's record of the bucket, choosing a new bucket name, and working from a new empty folder. Two failures require it. With a name that is already taken, the first Terraform apply's key and roles remain in your project. The first apply's bucket remains as well when **Test setup** or the External Storage activate request says that another organization has used the bucket.